A backend developer named Tomasz is wiring up a form in which each customer pastes the ARN of their AWS KMS key. His draft payload puts the ARN, the provider name and the customer's identifier side by side in one flat object, and he wants to check the layout before shipping.

For the Claude API's Create External Key endpoint (`POST /v1/organizations/external_keys`), which registers a KMS key as a config for his organization, the body has two levels. `type` and `kms_arn` describe the provider, so both go inside `provider_config`. `user_profile_id`, the ID of the user profile that represents the customer, sits at the top level:

```json
{
  "provider_config": {
    "kms_arn": "arn:aws:kms:us-east-1:111122223333:key/abcd1234-5678-90ab-cdef-000011112222",
    "type": "aws"
  },
  "user_profile_id": "uprof_01SDCCSbTxrXDpWc1phhtcfK"
}
```

`kms_arn` is the key's full ARN, up to 2048 characters. On Claude Platform on AWS, alias ARNs are rejected.